`createSdkMcpServer()` is the TypeScript Agent SDK function that creates an MCP server instance running in the same process as the application. It returns a `McpSdkServerConfigWithInstance`. Only `name` is required. The optional fields are `version`, `instructions`, `tools` (an array of definitions created with `tool()`), `alwaysLoad` and `timeout`, the last of which requires SDK v0.3.248 or later.

```typescript
function createSdkMcpServer(options: {
  name: string;
  version?: string;
  instructions?: string;
  tools?: Array<SdkMcpToolDefinition<any>>;
  alwaysLoad?: boolean;
  timeout?: number;
}): McpSdkServerConfigWithInstance;
```